# Design Note: An Organization Structure and Billing Digest from the Compliance API

**Goal.** Produce a digest of administrative changes using the Compliance API activity feed, `GET /v1/compliance/activities`. The endpoint lists activities for the caller's parent organization, or for the organization itself when it has no parent. The digest has three panels, each with its own `activity_types[]` values.

**Panel 1: structure and roles.** `parent_organization_child_attached` and `parent_organization_child_detached` show an organization being attached to or detached from a parent. For parent-organization admin roles, `parent_organization_member_updated` marks a grant or change and `parent_organization_member_removed` marks a removal. Updates to the parent's settings arrive as `parent_organization_settings_updated`.

**Panel 2: Centralized Management.** A parent organization's enrollment status changes through `parent_organization_centralized_management_enrolled` and `parent_organization_centralized_management_unenrolled`. One type, `parent_organization_centralized_management_setup_updated`, stands for several events: a start, an abandonment, a change of proposed administrators, a force approval of the remaining organizations, or completion. The panel therefore uses the neutral label "setup changed". Likewise, `parent_organization_centralized_management_organization_updated` can mean that an organization's approval changed or that its administrators were reminded to approve, so it is not labeled "approved".

**Panel 3: billing.** `payment_method_updated` refers to the organization's default payment method, while `payment_method_removed` refers to a saved payment method being removed. An upgrade of API billing to the prepaid plan is `platform_billing_upgraded_to_prepaid`, and a view of the cost report is `platform_cost_report_viewed`.

**Constraint.** Requests that use `activity_types[]` cannot also send `exclude_activity_types[]`, so each panel lists the types it wants.